**Claude in Microsoft Foundry, Claude Platform on AWS and the Google Cloud offerings**

Claude in Microsoft Foundry, Claude Platform on AWS, Claude Models on Google Cloud (Anthropic managed) and Claude Models on Google Cloud (Google managed) all take beta names, the identifiers of experimental features, in the `anthropic-beta` header, just as the Claude API does. Several betas go in one header, separated by commas:

```http
anthropic-beta: feature1,feature2
```

The Google managed offering reads only one such header and ignores any others. Not every platform accepts every beta.